Three things can stop a Compliance Access Key or Admin API key from authenticating on the Claude Compliance API, and each has its own message. A value that corresponds to no usable key yields `API key is invalid.` A disabled or deleted key yields `API key has been deactivated.` A Console Admin API key beyond its expiration date yields `API key has expired.` All three arrive with status 401 and the type `authentication_error`.